**Keeping retries when calling an undocumented endpoint**

Retries and other client options don't have to be given up when an endpoint is undocumented. The Anthropic TypeScript SDK lets you address such an endpoint by its path through the client you already configured, and that client's options carry over to the call. For a `POST` request with both a body and a query argument:

```typescript
await client.post("/some/path", {
  body: { some_prop: "foo" },
  query: { some_query_arg: "bar" }
});
```

Here `client` is an `Anthropic` instance. The method is named after the HTTP verb, so a `GET` request uses `client.get`, and other verbs have their own methods.